`model_does_not_support_mid_conversation_system` is how the API rejects a `system.message` event in Claude Managed Agents (beta) when the session's primary model does not accept that event. Where the primary model is a supported one, `system.message` appends privileged system-level context. That context is not confined to a single exchange: it applies to the turn that the event accompanies and to every turn after it.